An interrupted child thread in Claude Managed Agents (beta) stays silent toward the primary thread's agent. A child thread is any thread other than the primary one, and it sends that agent a report when a turn ends. A `user.interrupt` event removes that report. If the primary thread's agent is waiting on the child, it begins no new turn until other input arrives, for example a `user.message` from your client or a report from a different thread.